The platform team at an online furniture retailer exports security results to a spreadsheet and filters for rows whose reason reads exactly `passed`. Several healthy settings drop out of the filtered view.

In the security posture results of the Claude Compliance API (`GET /v1/compliance/organizations/{organization_id}/security_posture`), an automatic control, meaning one evaluated by an automatic check, can reach the `rating` `passed` through four values of `status`:

- `passed`: the current value meets the recommended value.
- `matches_profile`: the current value equals the recommended value.
- `exceeds_baseline`: the current value is stricter than recommended.
- `failed_check_accepted_risk`: the automatic check fails, but an accepted risk is in effect.

Filtering on `rating` catches all four. The last one deserves its own marker in the spreadsheet, because its check is failing even though it counts as passed. Directory sync set to Off with a desired state of On can appear this way.